A `409` with no `error_code` from `POST /v1/organizations/plugins` in the Claude Enterprise Plugins API has two possible causes. Another upload with the same name to the same marketplace is in progress, or a plugin that this API does not list holds the name. Retry with backoff. If the `409` persists for more than a few minutes, upload under another name by changing the manifest `name`.